**Review comments on a forward proxy cutover plan for an MCP tunnel (Claude Enterprise, Helm)**

The plan under review moves a running MCP tunnel stack behind the network's HTTP forward proxy:

```text
1. Apply the change to the stack.
2. Search the tunnel client's log for "relay authenticated".
3. Ask the network team to close the direct route to Anthropic.
```

**On step 2.** The log line shows that Anthropic accepted the connect token, and it doesn't show the route. A tunnel client that lacks the forward proxy's address dials Anthropic directly and passes this check anyway. Step 3 would then cut it off, as would an egress policy that closes the route.

**On step 3.** The direct route has to remain available until the client's `doctor` command confirms that the forward proxy is in use. Insert this check before step 3, after the rollout has ended and `kubectl -n mcp-tunnel get pods -l app.kubernetes.io/component=gateway` lists no old pod:

```bash
kubectl -n mcp-tunnel exec <pod> -c tunnel-client -- \
  /tunnel-client doctor --config /etc/tunnel-client/config/tunnel-client-config.yaml
```

Run it against each gateway pod in the list, with the pod's name in place of `<pod>`. An install with another name uses it in place of `mcp-tunnel`.

**Missing branch.** The plan should say what happens when one of the two `relay.anthropic.com` hostnames has no `path` line naming the forward proxy. The fix has three parts: set the address under `tunnel.client.extraEnv`, remove any `NO_PROXY` entry that matches that hostname, and apply the change. Run `doctor` again afterward, and hold step 3 until it passes.